**Q: I'm going to ask Claude to help me get the Daily brief quickstart working. What is it supposed to do before it touches any config?**

The quickstart's CLAUDE.md, the instruction file for Claude in `managed-agents/daily-brief` of anthropics/claude-quickstarts, tells Claude to invoke `/claude-api` first. That instruction applies whenever a user asks to set the project up, get it working or debug it.

Invoking `/claude-api` loads the Claude Managed Agents reference, which covers deployments, memory stores, vaults, webhooks and permission policies. CLAUDE.md directs Claude to treat that reference as the source of truth for any field it edits, and puts the rule bluntly: "Don't guess field names."